A ticket on a dance studio's scheduling app reads "subscribe to Claude through AWS," and the junior developer marks it done as soon as the subscription goes through. The senior engineer reopens it: there's no workspace ID yet, and nobody has signed in to the Claude Console.

Account setup for Claude Platform on AWS, the Anthropic-operated Claude API billed through AWS Marketplace, has four phases, and subscribing is only the first:

1. Sign up on the **Claude Platform on AWS** service page in the AWS Console.
2. Set up the Anthropic organization at `platform.claude.com/partner-signup`, where the browser lands after sign-up.
3. Create a workspace when the AWS Console prompts for one, and note its `wrkspc_` ID.
4. Sign in to the Claude Console, with access federated through AWS IAM.

The ticket becomes four subtasks, with three still open.